Roughly 50 to 80 lines is the target length for the working memory that Anthropic's productivity plugin gives Claude. Those lines are organized under five headings: Me (name, role and team), People (each nickname paired with a full name and role), Terms (each acronym with its expansion), Projects (each codename with a description) and Preferences. The file holding them is `CLAUDE.md`, which the plugin's `start` skill has Claude write from the information gathered during setup.